Claude Enterprise received three additions in an Anthropic announcement dated July 2, 2026: richer admin analytics, model-level entitlements and spend alerts. Anthropic explained the release by pointing to how Claude's work was changing. As Claude takes on increasingly difficult and complex agentic work across an organization, the company said, its usage and cost patterns look different from those of a standard chat tool.